**Why sending `[]` does not lift a domain restriction**

Developers sometimes send an empty list to mean "no limits" for an agent's web tool. Claude Managed Agents (beta header `managed-agents-2026-04-01`) does not read it that way, because each list must hold at least one domain. The request fails, and the message contains `allowed_domains: Empty list of domains is ambiguous. Provide at least one domain or null.` Two forms do remove the per-tool restriction from `web_search` or `web_fetch`: dropping the `allowed_domains` or `blocked_domains` field from the config entry, or setting that field to `null`.